# How to stop a `claude -p` worker from losing cross-session messages

Claude Code can hold an incoming message from another of your sessions, and a non-interactive `claude -p` worker has no approval dialog in which to release it. These steps show how to keep or deliver such messages.

**1. Identify the kind of hold.** The inbound default applies when no `crossSessionInbound` value is in effect, and decides from both sessions' permission modes. A message it holds lasts until the `dialogExpiry` deadline, which defaults to five minutes. A mode or settings change that allows the message in that window gets it delivered. After the deadline it is dropped, and a reachable sender is told it expired. An explicit `hold` value has no such deadline: the message is delivered when an `accept` later applies.

**2. To keep default-held messages until the session ends,** set:

```json
{
  "dialogExpiry": "never"
}
```

**3. To have messages delivered unattended,** give the worker this as its `--settings` value:

```json
{
  "crossSessionInbound": "accept"
}
```

The worker then takes messages even if the project's `.claude/settings.json` says `hold` or `refuse`.

**4. If messages still don't arrive,** look in managed settings and `.claude/settings.local.json`. A `hold` or `refuse` in either continues to apply despite `--settings`.

**Alternative to step 3.** The same `accept` in `~/.claude/settings.json` also works for the worker, with two differences: it affects your other sessions as well, and a project's `hold` or `refuse` stays in force.